# Questions and Answers About the MCP Enterprise Interest Group

The Enterprise Interest Group (Enterprise IG) brings together practitioners who deploy Model Context Protocol (MCP) in enterprises and records the protocol-level gaps they find.

**Must a use case be presented live at a meeting?**
Submission is asynchronous. A participant posts a use case or problem statement in GitHub Discussions or in a Discord thread, and the group reviews it during its monthly meetings.

**What happens to a requirement for an MCP extension?**
If the extension concerns something other than authorization, the Enterprise IG bundles the requirement with others of its kind and provides it as input to the Extensions Working Group (Extensions WG).

**How does the group relate to the Financial Services Interest Group?**
The Financial Services IG (FS-IG) shares several enterprise concerns with it, namely audit, compliance and regulated environments. Joint sessions and cross-posting between the two are coordinated where appropriate.

**Which documents has the group planned?**
Its charter names four planned discussion outputs. The Enterprise Pain Points Catalog has a target date of Q2 2026. The other three all target Q3 2026. One is Healthcare & Compliance Use Cases (PHI, BAA), where PHI is protected health information and BAA is a business associate agreement. Another is Enterprise Auth Requirements, which is intended as input to the Authorization IG. The last is a Gateway Deployment Patterns Document.